**We have working cURL requests and a Python prototype for Claude Managed Agents. To port to Java, I can just camelCase the field names, can't I?**

Don't rely on that. Java bindings should not be extrapolated from cURL request shapes or from an SDK in another language. That applies to classes, methods, namespaces, fields and behavior alike.

The Java SDK expresses requests through its own typed builders. Limited networking for an environment, for example, is `BetaLimitedNetworkParams` nested inside `BetaCloudConfigParams`, both in `com.anthropic.models.beta.environments`, and the call goes through `client.beta().environments().create(...)`. For any binding you haven't seen in a Java example, check the Anthropic Java SDK repository or the relevant docs page and copy the real name from there.